Returning a Claude Enterprise member to the limit they would normally inherit does not involve writing a new number. Take away the limit that was set for them individually, and their group, seat-tier, or organization default applies again. Check first that such a default exists, since a member with none at any level ends up with unlimited spend. The Spend Limits API operation for this is deleting the per-user override with `DELETE /v1/organizations/spend_limits/{spend_limit_id}`, which requires the `write:spend_limits` scope on an Enterprise Admin API key.